A researcher's agent clones a repository into `/workspace`, finishes its turn, and finds the folder empty when she sends a follow-up message the next morning. Her administrator had set the workspace disk size to zero to save storage.

That setting explains the loss. On the direct path of `cma-dispatcher` (`-claim-mode direct`), which creates one Sandbox per CMA session, `-workspace-claim-size 0` backs the mount with an explicit emptyDir. A suspend deletes the pod, and `/workspace` dies with it.

With a claim size configured (10 GiB by default), the dispatcher writes a `workspace` claim onto each Sandbox. The controller creates a PersistentVolumeClaim (PVC) owned by the Sandbox and binds it to the worker's mount by name. That PVC survives a suspend, is rebound on resume, and is removed when the Sandbox is deleted. The administrator should go back to a non-zero size.